With ten minutes before a demo, QA tester Daniel wants the smallest set of tests that shows whether video meetings in the company's Android app basically work.

The Meeting SDK Android runbook in the partner-built Zoom plugin for Claude lists three quick probes for a Zoom Meeting SDK integration. The first is that init and auth, meaning SDK initialization and authentication, succeed before any join or start attempt. The second is that the join/start flow completes once on the target platform without stale state. The third is that the core media controls, which are audio, video and share, respond to expected events.

Daniel runs them in turn on an Android device. He confirms that initialization and authentication passed, enters one meeting from a clean state, and then tries audio, video and sharing. The runbook is meant for use before deep debugging.